`<sql>` tags mark where the query sits in Claude's reply in the Claude Cookbook guide "Text to SQL with Claude" (September 23, 2024). The prompt tells Claude to provide only the SQL query, enclosed within those tags. A line of Python then takes the text after the opening tag, cuts it at the closing tag and strips whitespace, leaving the bare query. Here `result` is the text of Claude's reply from the Claude API:

```python
sql = result.split("<sql>")[1].split("</sql>")[0].strip()
```